To turn customers' bike-repair requests into records, a cycle shop's booking tool has long ended each call with an `assistant` message containing `{`, nudging Claude into JSON. On `claude-opus-5-6` the Claude Messages API answers that trick, known as a prefill, with a 400 error. The shop also wants the `job` field limited to `brakes`, `gears` or `tires`.

Structured outputs are the replacement when the goal is JSON that follows a schema. The developer deletes the trailing `assistant` message so that `messages` ends with a `user` message, then turns on structured outputs through `output_config.format`. The response is made to follow the schema.

Declaring `job` with an `enum` in the schema restricts it to the three listed options. One exception applies: on Claude 5.5 and earlier models, the restriction doesn't extend to capitalization, so code running on those models shouldn't depend on an exact letter case.